A research side-agent runs for twelve minutes before its parent agent calls the Claude API again. Elsewhere, someone planning a trip in a lengthy saved chat tends to reply only after a long pause. In each case the next request may land after a 5-minute prompt cache entry's lifetime has passed, though within the hour. Workloads like these are the ones meant for the extra-cost 1-hour cache, chosen by adding `"ttl": "1h"` to `cache_control`.